# Helm or Docker Compose: how the deployment changes MCP tunnel proxy diagnosis

The proxy in a Claude Enterprise MCP tunnel stack receives requests from the tunnel client and routes them to your MCP servers. Its errors appear in the proxy's log, but what you do with them depends on how the stack was deployed. Argo CD and `kubectl apply` installs follow the Helm instructions wherever their tool has none of its own.

| Topic | Helm | Docker Compose |
| --- | --- | --- |
| Startup errors | A new pod logs them in its `check` container | Read the proxy's log |
| `connection from a non-loopback address` | Needs investigation | Logged for each request; expected when `peer_addr` is the `tunnel-client` container's address |
| `no route for host` | No file fix listed here | Add the missing routes to `config/mcp-proxy.yaml` |

**The non-loopback warning.** On Helm, the line tells you that a peer other than the pod's own tunnel client connected to the proxy. Two checks follow: `networkPolicy.ingress.enabled` must be `true`, and the cluster's network plugin must enforce NetworkPolicy. On Docker Compose, the repetition is not the thing to judge. Look at `peer_addr`, because the warning counts as expected when that address is the one of the `tunnel-client` container.

**The missing route.** Docker Compose keeps server names and routes in separate files. Go down the `servers` list in `config/tunnel-client.yaml` and make sure that each name has a route in `config/mcp-proxy.yaml`.

On either deployment, editing a setting is followed by a second step, which is to apply the change.